`workspace_id: "wrkspc_..."` belongs on every `create` call in the Anthropic Ruby SDK when the Claude API key in use isn't scoped to one workspace. Such a key must name a workspace, and it does so per call, so each `create` in the program carries the argument.

```ruby
message = client.messages.create(
  model: :"claude-opus-5-6",
  max_tokens: 16000,
  workspace_id: "wrkspc_...",
  messages: [{ role: "user", content: "Name three prime numbers." }]
)
```